**Updating a stale plugin for Claude Code in the desktop app**

A product designer uses Claude Code through the desktop app. Her team released a new version of a formatter plugin, but her sessions keep using the old one. She installed it from a marketplace, the catalog that plugins come from, and it isn't on her claude.ai account.

Under those conditions, she updates it from a terminal:

1. Open a terminal in the session's folder, and install Claude Code if the machine has no `claude` command.
2. List the plugins to find the name and scopes, then update once for each scope:

```shell
claude plugin list
claude plugin update formatter@my-marketplace --scope project
```

3. Start a new session in the desktop app to load the new version.

If the list shows the plugin at more than one scope, she repeats the update command with each `--scope` value.